An operations agent built on the Claude API restarts servers through a tool. Its loop scans each response for anything that looks like a finished tool request and executes it immediately. One day it ran a command from a response that had in fact been declined.

A refusal can arrive after Claude has produced a complete `tool_use` block, the content block that asks the application to call a tool. The block looks whole, yet the response ends with `stop_reason: "refusal"`, which replaces the `stop_reason: "tool_use"` that would otherwise have appeared. A tool call from a refused response should not be run.

The loop should therefore inspect `stop_reason` before touching any `tool_use` block. If the value is `"refusal"`, it skips execution and discards the content produced so far. The presence of a well-formed block is not permission to act on it.